# Prompt cache diagnostics in the Claude Messages API

A response from `POST /v1/messages` can carry a `diagnostics` object. Its field `cache_miss_reason` explains why the prompt cache could not fully reuse the prefix of an earlier request, the one named by `diagnostics.previous_message_id`. The reason is an object whose `type` takes one of six values, and these fall into two groups.

**Four types report a difference between the two requests.**

- `model_changed`: the `model` or the `speed` is not the same as before.
- `system_changed`: the `system` value differs.
- `tools_changed`: the `tools` differ, for example because some were added, removed or put in another order.
- `messages_changed`: `model`, `system` and `tools` all match, but an earlier entry of `messages` differs, so the new request did more than append entries.

Each of these four includes `cache_missed_input_tokens`, an approximate count of the input tokens that would have been read from cache if the prefix had matched.

**Two types report that no comparison result is available.** Neither has a `cache_missed_input_tokens` field.

- `previous_message_not_found`: the API holds no stored record of the referenced request. This is not evidence that the current request changed.
- `unavailable`: the API can't give a diagnosis, although it processed the request normally. This type also covers requests where `model`, `system` and `tools` match while another prompt-affecting parameter, such as `thinking` or `tool_choice`, differs.

Two null cases have separate meanings. The whole `diagnostics` object is null when the request supplied no `diagnostics`, or when it did and no divergence was detected. A null `cache_miss_reason` means the diagnosis was still pending when the response was serialized.